**Ownership and origin of a downloaded skill**

Whether a downloaded Claude skill belongs to the organization or to one member is shown by `scope`, valued "organization", "personal" or "unspecified". A member-owned skill can name its owner in `owner_user_id`, which stays unset when the organization owns the skill. For a skill carried by a plugin, `plugin_id` gives the plugin and `marketplace_id` its marketplace, if there is one. These fields, like `skill_name` and `skill_version`, are optional on the `claude_skill_downloaded` activity that the Claude Compliance API returns from `GET /v1/compliance/activities`.